A minimal eval's price can be estimated before any Claude API request is sent, using inputs × configs × baseline cost per task. The inputs are about 20-30 real requests, pulled from production logs or written by hand, then frozen so that every configuration runs the identical set. This is the cheapest setup that clears a tradeoff lever such as effort or model choice. Running it is real API spend that needs a go-ahead first, and an effort sweep adds up because it means several configurations at several trials each.